When someone shows up at a deal meeting without being on the deal or existing in HubSpot, a new contact record is needed along with a link to the deal. Anthropic's worked cleanup example proposes both, and it does so as item 6 of the numbered review, so the user approves contact creation in the same pass as the field updates and activity logging. The example documents crm-autopilot, one of the skills in the Small Business plugin.